"Token Sanity Checks" is a list under the OAuth step of the WebSockets runbook in the Zoom plugin, a partner-built Claude plugin in the anthropics/knowledge-work-plugins repository. It has three items. The developer verifies that the token response is JSON and contains `access_token`, records the token's expiry and refreshes proactively, and, if auth fails intermittently, checks for clock skew and for stale cached tokens.